The Maven `<dependency>` element below installs the Anthropic SDK for Java, which provides access to the Claude API from Java applications:

```xml
<dependency>
  <groupId>com.anthropic</groupId>
  <artifactId>anthropic-java</artifactId>
  <version>3.27.0</version>
</dependency>
```

It holds three child elements. `groupId` is `com.anthropic`, `artifactId` is `anthropic-java`, and `version` is 3.27.0 in this example. The SDK needs Java 8 or a later version.